Courier positions go stale within minutes, yet a delivery-dispatch agent on the Claude API carries every location lookup from the morning onward in its history. By afternoon the outdated coordinates take up much of the available space, and the developer has started deleting them by hand with a fragile script.

Tool result clearing is meant for this. It is one of the strategies of context editing, and it clears old tool results in agentic workflows, where Claude calls tools repeatedly and each result otherwise stays in the context window. Trimming matters beyond space: accuracy and recall degrade as token count grows, an effect called context rot.

If the dispatch conversation as a whole regularly nears the limit, server-side compaction is the primary strategy; it is in beta for Claude 4.6 and later models and Claude Mythos Preview.